The classic renderer in Claude Code keeps the conversation in the terminal's native scrollback. Because the text lives there, `Cmd+f` and tmux copy mode work on it as usual. This differs from fullscreen rendering, the research preview alternative, which draws on the alternate screen buffer where the terminal's own search doesn't see the conversation. Running `/tui default` switches a session to the classic renderer.